During a code review, Elena notices that her teammate keeps two separate lists of request headers for starting an agent, one for AWS and one for Google Cloud. The lists have drifted apart, and she wants to know which lines should be identical.

Three lines are shared. The curl examples for Create Session, the beta Claude Managed Agents endpoint POST `/v1/sessions`, send the same content type, API version and beta headers on Claude Platform on AWS and on Google Cloud (Anthropic managed):

```bash
-H 'Content-Type: application/json' \
-H 'anthropic-version: 2026-10-21' \
-H 'anthropic-beta: managed-agents-2026-04-01'
```

Elena suggests moving these into one common block. The dates differ on purpose: `2026-10-21` goes with `anthropic-version`, and `managed-agents-2026-04-01` goes with `anthropic-beta`. The remaining headers stay platform-specific. The AWS example adds `x-amz-security-token` and `anthropic-workspace-id` next to SigV4 signing, and the Google Cloud example adds an `Authorization` header with an access token.